**Taking the delegation block off an agent**

When an agent no longer needs its stored configuration for handing work to other agents, an update can clear all of it at once. Skipping the field won't do so, because the Claude Managed Agents beta preserves omitted fields. The request needs an explicit null on `multiagent`, as in this Python call:

```python
client.beta.agents.update(
    agent.id,
    multiagent=None,
)
```

Ruby spells the value `multiagent: nil`, C# uses `Multiagent = null`, and TypeScript uses `multiagent: null`. The JSON form is `"multiagent": null`.